Claude 4.7 and later models, along with Claude Mythos Preview, use a newer tokenizer to encode text into tokens, the smallest units of a language model. For the same text it yields approximately 30 percent more tokens than earlier Claude models do. On those earlier models, a token represents approximately 3.5 English characters. Both figures are approximate, and exact numbers come from token counting with the model you plan to use.